Booking requests at a dog-grooming salon pass through a PHP backend, which has always compelled the model to call a calendar function on every message. The developer is preparing that backend for Claude Opus 5.6.

Compelling a call is no longer possible. In the Messages API, `tool_choice` is the field that governs tool use, and Claude Opus 5.6 accepts just two types for it: `auto`, which is the default, and `none`. Other types can return a 400 error. The field is spelled `toolChoice` in the PHP and Java SDKs and `ToolChoice` in C# and Go.

So the backend removes its forcing value, or sets the type to `auto`, and asks for the call in the prompt instead. A line such as "Check the calendar tool before you offer any appointment time" does the asking.